At the close of an eval hill-climb on a Claude-powered app, something brief accompanies the detailed artifacts. It refers readers to `report.html` for case-level results, with transcripts in the full viewer and trace files in the lite one, instead of repeating them inline. Its home depends on the user: the pull request description if a PR is wanted, a markdown file otherwise. Produced alongside the last `narrative.md` rewrite and `report.html` regeneration, this piece is the companion text report.